`anthropic.Anthropic()` creates the client that a Python script uses to run a Claude Message Batch from submission through to results. Four imports come before it. `anthropic` is the SDK, `time` supplies the pause between status checks, `MessageCreateParamsNonStreaming` comes from `anthropic.types.message_create_params` and describes a request's parameters, and `Request` comes from `anthropic.types.messages.batch_create_params` and represents one entry in the batch.

```python
import anthropic
import time
from anthropic.types.message_create_params import MessageCreateParamsNonStreaming
from anthropic.types.messages.batch_create_params import Request

client = anthropic.Anthropic()
```